**Q: A teammate told me the only way to retire a memory store from Go is to delete it. Is that true?**

No. The Anthropic Go SDK offers both a delete and an archive method on the beta service `client.Beta.MemoryStores`:

```go
var delBody anthropic.BetaMemoryStoreDeleteParams
deleted, err := client.Beta.MemoryStores.Delete(ctx, memoryStoreID, delBody)

var arcBody anthropic.BetaMemoryStoreArchiveParams
archived, err := client.Beta.MemoryStores.Archive(ctx, memoryStoreID, arcBody)
```

`Delete` sends DELETE /v1/memory_stores/{memory_store_id} and returns `*anthropic.BetaManagedAgentsDeletedMemoryStore`. `Archive` sends POST /v1/memory_stores/{memory_store_id}/archive and returns `*anthropic.BetaManagedAgentsMemoryStore`. The two calls are alternatives shown together for comparison. Each takes the store's ID as a string and has its own params struct.